Nadia administers Claude for a game studio. Four developers who work in a private multi-person Slack chat ask her to give Claude an extra repository just for them. She searches the admin settings for a page for their chat and finds none.

No such page exists. In Claude Tag, a group DM (a Slack direct message among several people) has no scope of its own, unlike a workspace or a channel. Nadia can't attach a bundle to a single group DM, and she can't turn Claude off in a single one either. Every group DM in a workspace is controlled together.

In a group DM, Claude works with the bundles, instructions, and repositories on the workspace's page and on the organization's **Slack** page. Adding the repository to the workspace's page would reach the developers' chat, along with every other group DM in that workspace.